**Why long tasks come third in a Claude Fable 5.2 migration**

A migration to Claude Fable 5.2 has a recommended sequence: sweep the effort levels, review the text carried over from earlier models, run the longest agentic tasks, and finally apply fixes one by one while measuring each. The third step is observation, and it links the cleanup before it to the fixes after it.

The cleanup covers everything that instructs the agent: system prompts, skills, agent files, memory files, notes and harness text. Practices in them that were built for earlier models are removed or put to a test. Carried-over text can bear on what the long runs show. A standing instruction to delegate, for example, may sit in a skill or an agent file, and cautions collect in memory files and notes over time.

During the long runs, the reader of the transcripts notes where Claude Fable 5.2 does any of the following:

| Behavior | What it looks like |
|---|---|
| Stops early | The turn ends before the work is done |
| Asks for approvals it doesn't need | Routine work waits for a person |
| Goes quiet | A long agentic turn looks silent to the user |
| Delegates more than the task needs | More subagents start than the job calls for |
| Adds to existing code | The code grows where a restructure was wanted |

These notes become the input to the fourth step. Each observed behavior gets its own prompt text or adjustment, and the team checks the result and the token cost of that change on its own tasks.